**Q: A colleague told me a SKILL.md file in Claude Code has no way to choose its model. Is that true?**

Your colleague is mistaken. The example-command skill in the example-plugin of Anthropic's anthropics/claude-plugins-official repository lists `model` among the frontmatter fields that skills in the `skills/<name>/SKILL.md` layout support. Frontmatter is the YAML block at the top of the skill file, and the `model` field there overrides the model. The example values given are "haiku", "sonnet" and "opus". The example-command skill documents the field in its reference list without setting it; its own frontmatter contains only `name`, `description`, `argument-hint` and `allowed-tools`.